Section 6, Study Intervention, has five subsections in the table of contents of Anthropic's clinical-trial-protocol skill (anthropics/healthcare). 6.1 Study Intervention(s) Administration covers the intervention's description and its dosing and administration. 6.2 Preparation/Handling/Storage/Accountability covers acquisition and accountability; formulation, appearance, packaging and labeling; product storage and stability; and preparation. Next come 6.3 Measures to Minimize Bias: Randomization and Blinding and 6.4 Study Intervention Compliance. Last is 6.5 Concomitant Therapy, which includes 6.5.1 Rescue Medicine.